# Design note: a staged move from mock tools to live support systems

**Context.** An agent built on the Claude Agent SDK workshop (anthropics/agent-sdk-workshop, Python) runs on the workshop's mock tools. The goal is to give it real articles, customer records and tickets.

**Decision.** Migrate one tool at a time. Each swap is verified before the next begins, and a single rewrite of all 19 tools is ruled out.

**Why stages work.** A tool defined with the `@tool` decorator has a fixed contract made of its name, its description and its input schema. Whether the function behind that contract reads a JSON file or calls an API is invisible to the model. A swap therefore replaces the function body and preserves the signature, which changes the data source without changing how the agent behaves. Converted and unconverted tools keep the same contracts they started with.

**Candidates.** Three of the tools suggested for early swapping match this goal:

- `search_knowledge_base` can be backed by the Notion API, the Confluence API or a search over an internal wiki.
- `lookup_customer` can be backed by Salesforce, HubSpot or the team's own CRM.
- `get_ticket` can be backed by Zendesk, Linear or Jira.

**Example plan.** For a team on Notion, HubSpot and Linear, the first stage rewrites the body of `search_knowledge_base` to call the Notion API while every other tool stays on JSON. Once that is confirmed to work, the second stage connects `lookup_customer` to HubSpot, and the third connects `get_ticket` to Linear.

**Rule for every stage.** The name, description and schema passed to `@tool` must be identical before and after the change.